# Questions about implementing MCP Events in TypeScript and Python

The answers reflect SEP-3415, the Model Context Protocol Events extension proposal (Final, Extensions Track, created 2026-10-05), which lets clients subscribe to upstream occurrences by poll, push or webhook.

**Which TypeScript code implements it?** The reference implementation was typescript-sdk pull request #3209 on the official MCP TypeScript SDK. It covers both server and client and all three delivery modes. The code sits under experimental `ext/events` subpaths, and the SEP recorded the pull request as in review.

**What exists for Python?** The SEP listed `mcp-webhook-events`, which is a server-side implementation. It layers `events/list`, `events/subscribe` and signed webhook delivery over the official MCP Python SDK, with no fork of that SDK.

**Which one has a client side?** Of these two, the TypeScript pull request is the one described as implementing the client as well as the server.

**Can I subscribe to `mcp.task.updated` to hear when a long task finishes?** SEP-3415 does not define that event type. It appears only as an open question, sketched with arguments `{taskId}`. Clients learn of task state transitions by polling `tasks/get`, or through `notifications/tasks` on a live `subscriptions/listen` stream.

**Are resource and list changes available as reserved events?** They are in the same position. `mcp.resource.updated` (arguments `{uri}`) and the `mcp.{tools,resources,prompts}.list_changed` types were raised as possibilities and are not features of the extension. Whether the protocol should reserve an `mcp.*` event-name prefix at all was also left undecided.